# Troubleshooting: structured outputs on the Claude API are slower than expected

**Background.** Structured outputs make the response follow a JSON schema that you send in `output_config.format`. A prompt can only request a format, while the schema enforces it. The latency benefit has two parts: the model generates no preamble, because the reply is nothing but the JSON, and your code never has to retry a response that failed to parse.

## Symptom: the first call with a schema is slow, and later calls are quicker

This is expected. When the API sees a new schema, it has to turn it into rules that limit what the model can write, and that work adds time to the first request. The rules are then cached, and they stay cached for 24 hours after their last use.

## Symptom: the slow call keeps returning

Check two causes.

- **The schema changes.** A changed schema pays the first-request wait again. Keep the schema stable instead of editing it from request to request.
- **The schema is rarely used.** If more than 24 hours pass without a request that uses it, the cached rules are gone and the next request waits while they are rebuilt.

## Symptom: adding a schema saved no time at all

Look at how the application produced its answers before. An agent that already delivers its answer through a custom tool, with the tool constraining the output in the way structured outputs would, has nothing left for a schema to remove. The desk agent in the Claude Cookbook's latency guide (November 2, 2026) was in that position. The case where a schema pays off is a free-text answer that would open with a preamble or that your code would otherwise have to parse.